An on-call engineer for a podcast transcription service reads a Claude API failure that says an effort level "is not supported when thinking is disabled on this model" and suggests "enable thinking". The engineer is puzzled, because the Claude Sonnet 5.5 request never contained the word `disabled`. It sent `{"type": "between_tools"}`.

Errors about turning off thinking use both phrases in a fixed sense. "Thinking is disabled" covers `"between_tools"` as well as `"disabled"`, so the message does describe this request. "Enable thinking" means adaptive thinking, which can be chosen in two ways: leave `thinking` out of the request, or send this:

```json
"thinking": {"type": "adaptive"}
```

These errors come back as 400 `invalid_request_error` responses, so the engineer's alerting can match on that status and type, and the remedy is a change to the request.